A smaller model or a lower effort level can make a Claude API application faster and also score lower on the project's eval. How low is acceptable depends on what the user said. With no answer from them, the change has to match the current score within ordinary noise between runs. With permission to lose some quality, a user-supplied number sets the minimum, and the eval's passing score fills in otherwise. The `/claude-api latency-optimize` workflow calls this threshold the quality bar.